While configuring a catalog-writing agent for a furniture retailer, a developer wants to choose the geography where the model does its processing and have every job follow that choice. He looks for the setting among his workspace and networking options.

In Claude Managed Agents (beta), the control for where model inference runs, the data residency setting, belongs to the agent's model configuration. It is `model.inference_geo`, set on the agent, which is the persisted config holding the model, system prompt and tools.

If the retailer's agent already exists, he adds the setting by updating it with `POST /v1/agents/{id}`. That creates a new version: new sessions get the latest, and running sessions keep their pinned version. When a single job should run in a different geography, he doesn't need a second agent, because the value can be overridden per session.